**Hook execution time in Claude Code mods**

A hook in a Claude Code mod (a plugin whose hooks module registers handlers for events) has a limit on its own execution time for each event. The limit is 40 seconds on v2.1.339 or later and 10 seconds on earlier versions. A `prompt.edit` hook is the exception and gets 50 milliseconds. Time inside the hook's `next` argument isn't counted, and neither is time in a mods API call, except that `$.clock.sleep` does count. Claude Code skips a hook that goes over its time limit.